# Worked Example: Pricing Two Workloads on Claude Opus 4.5

Prices on the Claude API are quoted per million tokens (MTok). Claude Opus 4.5 charges $5 / MTok for input and $25 / MTok for output. Its replacement, Claude Opus 5.6, has lower base prices of $4 and $20.

## A bulk job

Suppose a job uses 10M input tokens and 2M output tokens. On Claude Opus 4.5 the input costs $50 and the output costs $50, for a total of $100. Batch API requests are discounted 50% on both input and output, so the batch price is $50. The same token counts on Claude Opus 5.6 cost $80, or $40 through the Batch API.

## A repeated prompt prefix

Prompt caching stores part of a prompt so that later requests read it at a reduced rate. Claude Opus 4.5 has three caching prices:

| Operation | Price / MTok | Cost for 100K tokens |
| :-- | :-- | :-- |
| 5-minute cache write | $6.25 | $0.625 |
| 1-hour cache write | $10 | $1.00 |
| Cache read | $0.50 | $0.05 |

A 100K-token manual sent uncached in 21 requests costs 21 × $0.50 = $10.50. One 5-minute write followed by 20 reads costs $0.625 + $1.00 = $1.625. With a 1-hour write, the total is $2.00.

## Reusing the calculation

The $0.50 read price is 10% of the Claude Opus 4.5 input price, and that percentage is not universal. Reads cost 5% of base input on Claude Opus 5.6, Claude Opus 5.5, Claude Sonnet 5.6 and Claude Sonnet 5.5. They cost 2.5% on Claude Fable 5.2, Claude Mythos 5.2, Claude Fable 5.1 and Claude Mythos 5.1. On Claude Opus 5.6, 5% of $4 is $0.20 / MTok.